Shoppers use a flat-pack furniture helper when they get stuck on assembly steps. Its developer wants to know if the cluttered instructions behind it could be tidier, but he wants no surprise charges and no long review document.

He can ask `/claude-api latency-optimize` that question. Where the prompt text itself is the lever on Claude API latency, it runs `/claude-api prompt-audit` on that prompt as part of its answer, in read-only fashion and without asking him anything. It takes the audit's pattern tables and keep list as the reference for instructions that are dated, repeated or contradict each other. It runs none of the audit's billed checks, and it produces neither the full report nor the diff. The findings are folded in briefly: where each one is, which pattern it matches, and what edit is suggested, each described as a proposal.